Valid AWS credentials alone don't guarantee that Terraform will run against Claude Managed Agents on Amazon Bedrock. The Anthropic Terraform provider signs its requests using the default AWS credential provider chain or the `aws_profile` profile, yet a leftover environment variable can still block it. Claude Managed Agents doesn't accept an Amazon Bedrock API key, so with `platform = "bedrock"` the provider stops if it finds that key's variable set. The variable to unset is `AWS_BEARER_TOKEN_BEDROCK`.